**Worked example: the checkout 5xx postmortem in Claude Cowork**

An engineer needs a postmortem for an incident tracked in the Slack channel `#inc-2026-04-22-checkout-5xx`. She follows Claude Academy's "Draft the incident postmortem" use case, an engineering exercise of about 10 minutes in which Claude Cowork produces a timeline, root cause, and action items from an incident channel.

First she gathers files into one working folder and points Claude at it:

```
Incidents / 2026-04-22-checkout-5xx
  postmortem-template.md
  checkout-service-logs.txt
  error-rate-graph.png
```

A runbook would belong here too, along with any other log exports or graph screenshots.

Next she adds a connector for each tool Claude should use, keeping permissions and access under her control. Through the Slack connector, Claude can read the whole incident channel and collect each timestamp, decision, and status update. Through the PagerDuty connector, it can get the alert timeline, the people who were paged, and the times the incident was acknowledged and resolved.

Then she sends the prompt:

```
From #inc-2026-04-22-checkout-5xx, reconstruct the sequence of events with timestamps, write the customer impact summary, identify the root cause and contributing factors, and draft the postmortem in our template with owners on every action item. Be blameless: describe what the system did, not who made a mistake.
```

Claude takes the template from the working folder. The draft, the timeline, and the action-item tracker are written back to that same folder, next to the logs and the graph.